**`thinking` on the Messages API: the model decides what can be disabled**

The `thinking` setting of a Claude Messages API request controls thinking, the reasoning Claude does ahead of its answer. Thinking is on by default. One value turns it off:

```text
thinking: {"type": "disabled"}
```

That value works only on models that accept it, so whether a request can run without thinking depends on the model it names. The opposite case also exists: where thinking is off by default, the developer sets `thinking` in the request to turn it on.